**Thinking configuration has three components**

On the Claude API, thinking configuration is made up of the `thinking` field, display defaults and limits. The field is the setting a request sends, and what is done with each of its values is defined per model. Display defaults are a second component that a developer needs to know. The third is the set of limits that apply when thinking is in use. Writing the field into a request addresses only the first of the three.